When an HTML email needs changes, or a user-owned mockup, design or piece of copy has to become inbox-safe HTML, the approved copy, brand elements and campaign requirements need to survive the process. Email Design & Copy - Automations.app, a Claude marketplace plugin, assigns this revision and conversion work, with those items kept intact, to its `edit-email-html` skill.